**Why every proxy copy needs matching configuration**

A Claude Code session isn't tied to one copy of the proxy: behind a Kubernetes Service or load balancer, it can reach whichever one is there. Each copy therefore needs an identical request hook, secrets file, set of proxy settings, interception CA and listener certificate. Separate keys aren't necessary, since a single Agent Proxy key can be shared among them. These rules govern running more than one replica of the self-hosted Agent Proxy (public beta), which also works with just one replica.